The PubMed connector takes three steps for an individual Claude user to set up. Open Settings > Connectors, find "PubMed", and click "Connect". The connector is a remote integration that lets Claude search and read biomedical research from the PubMed database. This route is for individual users; organization Owners on Team and Enterprise plans add PubMed for their team through Admin settings instead.